**What does request filtering look like in a TypeScript driver for Claude's browser toolset?**

*First time doing this. I'm using Playwright and already have a function that says whether a URL is OK.*

Register a route handler on the Playwright browser context, inside your driver class for the Anthropic TypeScript SDK's browser toolset (beta):

```typescript
await context.route("**/*", (route) =>
  isAllowed(route.request().url()) ? route.continue() : route.abort("blockedbyclient")
);
```

`isAllowed` is that function of yours: it takes a URL string and returns a boolean. Reuse the one behind your `urlPolicy`, the check the SDK runs on `navigate` URLs, so both places enforce identical rules. Permitted requests go on with `route.continue()`, and the rest stop at `route.abort("blockedbyclient")`. Be aware that a hook like this one doesn't see redirect hops, WebSocket handshakes or requests from service workers.